# Troubleshooting: failed deletes of organization webhook endpoints

This entry covers errors from `DELETE /v1/organizations/webhooks/{webhook_endpoint_id}`, the Claude API method that deletes an organization webhook endpoint.

## The request returns 404

A `404` here does not have to be about the ID in the URL. Two conditions produce this status, and both are worth checking:

- **The beta header is absent.** Every request needs `anthropic-beta: webhooks-2026-10-07`. Without it, the server behaves exactly as though the API were not there. Inspect the headers that your client actually sends and add the missing one.
- **The feature is not on for your organization.** Anthropic enables organization webhook endpoints separately for each organization. Until that has happened for yours, requests come back as `404` even with the header in place.

Start with the header, because it is the part of the request that you control. Also confirm that your organization is eligible: the feature is in beta, and it is unavailable to any organization with HIPAA readiness enabled.

## The request returns 403

Look at `error.details.error_code` in the response body. The code specific to this method is `sandbox_egress_restricted`, which arrives with HTTP status 403.

## The request returns some other error

The general HTTP errors that apply to any Claude API method can occur on this call too, so a failure is not limited to the cases above.